The report template for the S&P Global earnings-preview-beta skill (anthropics/financial-services) shows an AI disclaimer banner at the top of the first page, above the cover header, and repeats it at the top of the appendix, above the appendix title. The wording is the same in both places: "Analysis is AI-generated — please confirm all outputs". The markup uses the `ai-disclaimer` class:

```html
<div class="ai-disclaimer">Analysis is AI-generated — please confirm all outputs</div>
```